Authentication tokens from an OAuth sign-in to a remote Model Context Protocol (MCP) server are handled by Claude Code itself. After you log in to a server such as Sentry's through the `/mcp` menu and your browser, Claude Code stores the tokens securely and refreshes them automatically. Running `claude mcp logout <name>` in the shell clears the stored credentials for a server.